`server_tool_results` is an optional field inside `url_sources` on the Claude Messages API web fetch tool. It selects the server tools whose results supply URLs that `web_fetch` may fetch. Four variants exist: `all`, `none`, an `only` list and an `except` list, and the lists name server tools declared in `tools[]`. Whatever the setting, results from `web_search` and `web_fetch` are the only server tool results that ever contribute. Each list entry is an object with type `tool_reference` and a `name`.

```json
{
  "type": "web_fetch_20260318",
  "name": "web_fetch",
  "url_sources": {
    "server_tool_results": {
      "type": "only",
      "tools": [{"type": "tool_reference", "name": "web_search"}]
    }
  }
}
```